Sofia, an events coordinator, hears from a coworker that the team can now ask Claude for help inside Slack. She has a request ready but doesn't know where to type it or whether anything has to be in place first.

Claude Tag is what her coworker means, and handing it a first task takes two steps. First, Sofia checks that Claude Tag has been added to her Slack channel. Second, she sends it her first message. Claude Academy walks through this in "Hand Claude Tag your first task", part of the collection "Building effective human-agent teams". If she wants ideas for what that message could ask, the collection's "Tasks to try with Claude Tag in your workspace" lists tasks together with the prompt that starts each one.